A developer at a grocery delivery service signed in as an admin with the `ant` CLI and exported his token, yet his member-management script still behaves as if it were using his everyday key. His shell startup file sets `ANTHROPIC_API_KEY`.

That variable explains the symptom. While `ANTHROPIC_API_KEY` is set, the Anthropic SDK and the `ant` CLI use the API key and not the token in `ANTHROPIC_AUTH_TOKEN`. To call the Admin API, Claude Platform's organization-management interface, with an `org:admin` access token, he has to clear the key in that shell:

```bash
unset ANTHROPIC_API_KEY
export ANTHROPIC_AUTH_TOKEN=$(ant auth print-credentials \
  --profile admin --access-token)
```

Here `admin` is the profile he signed in under with `ant auth login --profile admin --admin`. From then on, the SDK and the CLI send the exported token on every call in that shell, whichever `ant` profile is active.